**Q: Why four buckets in the k12-teacher-skills evals? What are they trying to capture overall?**

The four buckets (Pedagogy, Rigor, Output/Formatting and Model Scaffolding, abbreviated P/R/O/M) reflect two paired goals, according to the evals README in Anthropic's k12-teacher-skills repository. One goal is quality, which asks whether an AI-generated output reflects strong pedagogy and appropriate rigor. The other is usability, which asks whether the output is formatted and scaffolded in a way that a real teacher can actually use. A generated lesson plan scored against these rubrics is therefore judged both on its instructional substance and on whether it works in a teacher's hands.